**There's a lot to Zoom's prebuilt video UI. In what order should I learn it?**

The ui-toolkit/web skill in the partner-built Zoom plugin (anthropics/knowledge-work-plugins) lays out a three-level learning path for the Zoom Video SDK UI Toolkit.

At the Beginner level, you read the SKILL.md overview, follow Quick Start - Composite (the full UI in one container), generate a JWT authentication token on the server, join your first session and explore the available features.

Intermediate learners try Component Mode (individual UI pieces), add event listeners, customize the theme, add virtual backgrounds and integrate the toolkit with their framework.

The Advanced level has you access the underlying Video SDK, subscribe to quality statistics, handle all edge cases, implement custom layouts and build a production-ready app.